A cloud environment with limited networking, where package managers and MCP servers are still permitted, is described for Claude Managed Agents by a short JSON body:

```json
{
  "name": "my-dev-env",
  "config": {
    "type": "cloud",
    "networking": {
      "type": "limited",
      "allow_package_managers": true,
      "allow_mcp_servers": true
    }
  }
}
```

Two keys sit at the top level: `name` labels the environment and `config` carries its settings. The key `type` appears twice, once for the environment (`cloud`) and once for its networking (`limited`). Sending this body over raw HTTP, with the `managed-agents-2026-04-01` beta header, to `POST https://api.anthropic.com/v1/environments` creates the environment.